**`server.Run` with `mcp.StdioTransport` (MCP Go SDK)**

`server.Run` starts a Model Context Protocol (MCP) server built with the MCP Go SDK. It accepts a context and a transport, and passing `&mcp.StdioTransport{}` runs the server over stdio. The method returns an error, which the tutorial weather server hands to `log.Fatal`. A stdio server must never use `fmt.Println()` or `fmt.Printf()`, because writing to stdout corrupts the JSON-RPC messages and breaks the server.

```go
if err := server.Run(context.Background(), &mcp.StdioTransport{}); err != nil {
	log.Fatal(err)
}
```